While drawing a timeline view for a podcast advertising agent, a developer pairs each result with its request and notices that the last result matches none of the database lookups.

Programmatic tool calling on the Claude API, which lets Claude Opus 5.6 call your tools from code in a code execution container (`code_execution_20260120` or later), has two kinds of pairs:

| Result block | Its `tool_use_id` refers to | Example |
|---|---|---|
| `tool_result`, sent by your client | the programmatic `tool_use` block's `id` | `toolu_def456` |
| `code_execution_tool_result`, returned at completion | the code execution `server_tool_use` block's `id` | `srvtoolu_abc123` |

The final result therefore belongs to the script run as a whole. For nesting lookups under their script in the timeline, use `caller.tool_id` on each programmatic `tool_use` block, which holds the `id` of the `server_tool_use` block that made the call.